Catching `\Anthropic\Core\Exceptions\APIStatusException` is the first step in the Anthropic PHP SDK's pattern for classifying a Claude API error. The call to `$client->messages->create(...)` sits in a `try` block. Inside the `catch` block, the exception's `type` property is followed by PHP's nullsafe operator `?->` to reach `value`, a string such as `"rate_limit_error"`.

```php
try {
    $client->messages->create(...);
} catch (\Anthropic\Core\Exceptions\APIStatusException $e) {
    echo $e->type?->value;
}
```